**Design note: a test plan for choosing a Claude model on latency**

*Goal.* Decide whether our agent on the Claude API should move to another Claude model to finish tasks sooner.

*Candidates.* We take them from the current model lineup, both smaller and larger than the model we run today. Larger models are included because greater capability sometimes means fewer turns to a finished task. Any extra cost per task from a larger model is charged against our cost limit.

*Preparation.* A model switch is a migration. Before we time a candidate, we apply that model's breaking changes, either in a test runner or behind a flag, so that the measured request is the one we would ship. The complete migration is reserved for the single model we finally adopt. Every candidate also gets an explicit effort level (the setting for how many tokens the model spends), because default levels are not the same across models.

*Metric.* The primary figure is seconds per completed task on our eval. Output tokens per task are reported in the adjacent column, which makes it visible when a fast-writing model loses its lead by writing more.

*First output.* We do not treat time to first token (TTFT) as a stand-in for what users see. A candidate that thinks before answering can post a shorter TTFT and still put visible output on the screen later, so we record time to first visible output separately.

*Deployment.* The chosen model is assigned per conversation and is not swapped partway through one.